**Q: Can I grab a Claude username now and rename it later, or hand it to my other account? I figure once I claim it, it's mine.**

You can't rename or move it. Each Claude account can have one username, the unique public @name used in your profile link, and it is tied to the account you choose it on. After you choose it, you can't change it, transfer it, or sell it, so sign in to the account you want to keep it on before you pick. Claiming a username also doesn't give you ownership of it or verify your identity. Anthropic may change, remove, or reassign it. Claude profiles and usernames are in beta on Ultra plans.